Before asking Anthropic to enable the **Continue with Claude** dialog box (beta), undo the limits on your OAuth app. Publishing it for review moves it on from **Testing**, and an organization-only app has to be opened to other people. Your login page should display the Claude sign-in button to all visitors, since users who register through the dialog box depend on it for later sign-ins. Check for any review still open, including a previous connector request, because you usually submit when none is. The state to reach in the Claude Console is status **Active** with **Who can link** showing **Any Claude user**.